**Where to look in a Pinecone search result**

An identifier such as `description_1771`, a score, stored metadata and an empty list of values accompany every hit in the example search from the Claude Cookbook's Python recipe "Retrieval-augmented generation using Pinecone", published February 18, 2024. They appear as `id`, `score`, `metadata` and `values` inside each entry of the `matches` list. The example five-result query (`top_k=5`) reported 6 read units, found at `read_units` under `usage`. Alongside these sits `namespace`, which came back empty. All of this is the response object returned by Pinecone's `index.query`.

```python
results = index.query(vector=question_embed.embeddings, top_k=5, include_metadata=True)
results
```